Every tool function in a bike-rental support agent is wrapped in hand-written start and finish log lines. The agent checks dock availability and looks up ride history through the Anthropic SDK's tool runner, and each new tool needs yet another wrapper. The calls to Claude have a separate wrapper of their own.

OpenTelemetry tracing in the Anthropic SDK covers both kinds of work. The SDK can emit one span, a traced unit of work, for each request that it sends. It can also emit one span for each tool use that the tool runner runs. A dock lookup run by the tool runner therefore gets its own span, and so does each request to Claude.

The developer installs the latest SDK version and registers an OpenTelemetry tracer provider before the first call to be traced. The application's exporter then sends both kinds of span to the observability platform.